**Capping how many memories Terraform fetches**

By default, listing a memory store through the Anthropic Terraform provider fetches every item, and an explicit value of 0 has the same effect as setting nothing. To stop after a certain count, give the data source a maximum number of items. On `anthropic_beta_bedrock_memories`, that limit is the optional numeric argument `max_items`.

```hcl
data "anthropic_beta_bedrock_memories" "all" {
  memory_store_id = "memstore_..."
  max_items       = 0 # 0 or unset fetches all items
}
```